A family shares one laptop for a neighborhood tool-lending site. One person stays logged in, another clicks the Claude login button, and the callback code attaches the new identity to whichever account has the active session. Sign in with Claude, a Beta Service, rules this out: an app must not store the `sub` on an account only because the browser is logged in to it.

The `sub` claim in the ID token identifies a person to one OAuth app, and later sign-ins find the account by it. For a new `sub`, the app stores it on one of these:

- a newly created account, when no account has the email address
- the account with that address, when `email_verified` is `true`
- the account with that address after the user logs in to it once, when `email_verified` is absent

The app then starts its own session.